`session.status_terminated` is a Claude Managed Agents session event on which an event loop should break. It forms a second exit condition next to a `session.status_idle` event whose stop reason is anything other than `requires_action` (the reason that signals the session is waiting on the client). In the PHP SDK's beta event stream, the check compares only the event type:

```php
if ($event->type === 'session.status_terminated') {
    break;
}
```